Listing users, organizations, roles, role permissions, groups, group members, projects, project attachments, local or remote sessions, or session messages through the Compliance API does not involve `after_id` or `before_id`. On these Claude Platform endpoints, the client continues by taking `next_page` from the prior response and passing it back exactly as received. If the token arrives malformed, the result is status 400 with type `invalid_request_error`, worded differently from one endpoint to another. The query parameter that carries this opaque token is `page`.